**MCP Tunnels: questions from the network team**

MCP Tunnels (private beta) connects Claude to private MCP servers through cloudflared, Cloudflare's tunnel agent, and the Anthropic-provided MCP Gateway.

*Which traffic must the firewall allow?*
cloudflared needs outbound port 7844, TCP and UDP, to Cloudflare's edge at 198.41.192.0/19 and 2606:4700:a0::/44. Blocking it is one common reason that a tunnel fails to connect, and an invalid tunnel token is another. The cloudflared logs are the place to look.

*What does "failed to sufficiently increase receive buffer size" mean?*
cloudflared is reporting a QUIC transport tuning issue, which you adjust by following the quic-go UDP buffer documentation.

*Our OAuth server has a source IP allowlist. Must we add Anthropic's egress ranges?*
No. A split-endpoint configuration sends discovery, client registration and token exchange through the tunnel and leaves `/authorize` on the allowlisted hostname. The user's browser visits that endpoint after Claude reads `authorization_endpoint` from the metadata and redirects it, so Claude needs no access to that URL.

*How is that set up?*
Add a gateway route such as `auth: http://your-auth-server:8080`. Have `/.well-known/oauth-authorization-server` return `issuer` as `https://auth.<tunnel-id>.tunnel.anthropic.com`, `token_endpoint` and `registration_endpoint` as `/token` and `/register` on that same host, and `code_challenge_methods_supported` as `["S256"]`. Only `authorization_endpoint` uses `https://<your-allowlisted-host>/authorize`. Finally, point the MCP server's `/.well-known/oauth-protected-resource` at the tunnel issuer.

*Does each additional MCP server need its own certificate?*
It does not, since the wildcard certificate covers every subdomain, and cloudflared is left untouched as well. Add the route, apply it with `helm upgrade` or `docker compose restart mcp-gateway`, and register the new hostname in Claude.